During code review at a piano tuning booking service, a reviewer notices that the same internal host appears twice in the settings file, once with `:443` and once without. She asks whether one is a typo.

Both are correct. Self-hosted Claude Managed Agents has two lists for MCP (Model Context Protocol) servers, which give agents tools, and they treat ports differently:

```yaml
mcp:
  allowed_hostnames:
    - mcp.internal.example.com:443
  private_hostnames:
    - mcp.internal.example.com
```

An `mcp.allowed_hostnames` entry can carry a port, as in `mcp.example.com:443`, and should when the host runs other services. Leaving it off lets anyone who can save an agent point it at any port on that host. An `mcp.private_hostnames` entry, used for names resolving into `10.0.0.0/8`, `172.16.0.0/12`, or `192.168.0.0/16`, is written without a port. A name belongs in that second list only if you control its DNS records.